A security audit calls for inspecting an organization without modifying it. Among the scopes available to a Claude Enterprise Admin API key, one is meant for that purpose and is limited to reading. Its name is `read:org_audit`. A key that carries only this scope can examine records such as members or plugin settings, but it cannot upload a plugin, remove a member or replace the IP allowlist.